**Is there a BrowserStack integration for Claude? I keep seeing it mentioned but I'm not sure what it's for.**

Yes. BrowserStack is listed as a plugin in the Claude marketplace, under the listing name mcp-browserstack-com. Its stated purpose is to "Plan, run, debug, and fix tests across web and mobile." That tagline covers the stages of a testing cycle: deciding what to test, executing the tests, working out why something failed, and repairing it. The scope includes both web and mobile testing. The marketplace page has an "Add to Claude" link for adding the plugin.